**Schema request on `claude-sonnet-5-5`: how do I let it fall back to something newer?**

*Claude API, server-side fallback beta, structured outputs. Currently on default routing.*

Name the newer model in `fallbacks`. When a request has a schema and the requested model is Claude 5.5 or earlier, that is the only way it reaches a model later than Claude 5.5. With `fallbacks: "default"`, the API skips those models, so the refusal can stand.

Listing one has two consequences. The attempt follows the newer model's rules, so in rare cases it stops with `schema_enforcement_failed`. And if the request includes a strict server tool other than code execution, the API answers with a 400 error.